Producing a .docx or .pdf is materially slower than writing markdown, so an advisor's meeting prep starts as markdown and is converted with the docx skill only on request. If it is unclear whether the converted document should hold just the latest analysis or the whole session's work, Claude asks a single time before generating it, and it skips the question when nothing is ambiguous. Titles of articles from the research platform remain linked to their `source_url` after conversion. Anthropic's Claude for Financial Advisors plugin sets these rules in its `/pre-meeting` skill.